To let one Claude turn span several Messages API requests on Amazon Bedrock, choose among Claude Haiku 5.5, Claude Sonnet 5, Claude Sonnet 5.5, Claude Opus 4.8, Claude Opus 5, Claude Opus 5.5, Claude Mythos 5, Claude Mythos 5.1, Claude Fable 5, and Claude Fable 5.1. Those ten models have the beta feature that pauses a long response and continues it from a resumption token, named Resumable Messages. The list applies to Amazon Bedrock rather than Amazon Bedrock (bedrock-runtime), and it excludes AWS GovCloud.